Diminishing returns show clearly when Claude Opus 5.5 is pushed to work harder on Anthropic's SWE-bench Pro subset. The first two steps up the effort scale were inexpensive: 87.4% solved for $0.11 USD at `low`, 92.8% for $0.21 USD at the default `medium`, and 95.3% for $0.29 USD at `high`. All are costs per task attempted, not per solved task. The next step more than doubled the price, to $0.74 USD, for 96.7% in a single run, and that level is `xhigh`.